`client.beta.deployments.run` is the method in the Python and TypeScript SDKs for RunDeployment, part of Claude Managed Agents (beta). It fires a scheduled deployment immediately, without waiting for the next time on the cron schedule. Over HTTP the call looks like this:

```
POST /v1/deployments/{deployment_id}/run
anthropic-beta: managed-agents-2026-04-01
```

A run started this way is marked with `trigger_context.type: "manual"`. The operation is also available while the deployment is paused.